**Tracing one value: the tunnel domain in an MCP tunnel Helm deployment**

Every MCP tunnel on Claude Platform (research preview) has a tunnel domain. Claude reaches an upstream MCP server at a subdomain of it: a route named `docs` under `gateway.config.routes` becomes `docs.<your-tunnel-domain>`. How the Helm chart learns the domain depends on `setup.enabled`.

*When `setup.enabled` is true.* Under programmatic access, the chart takes the domain from the Secret and injects it as a `-tunnel-domain` flag, so nobody types it into `values.yaml`. An operator still needs it to verify the deployment and has two places to look. One is the cluster:

```bash
kubectl -n mcp-tunnel get secret mcp-tunnel \
  -o jsonpath='{.data.tunnel-domain}' | base64 -d
```

The other is the tunnel's detail page in the Claude Console, reached from the MCP tunnels page at `platform.claude.com/workspaces/default/resources/mcp-tunnels`. The sidebar's workspace picker must be set to the workspace that holds the tunnel.

*When `setup.enabled` is false.* Manual provisioning begins in the Console: create the tunnel, get its token, and copy the domain from the detail page. The domain is then entered by hand in two places. The first is a required key in `values.yaml`:

```yaml
gateway:
  config:
    tunnel_domain: YOUR_TUNNEL_DOMAIN_HERE
```

The second is the server certificate that the operator generates. The proxy listens on plain WebSocket and carries inner TLS (TLS within that stream) using this certificate, whose SAN must list `*.<tunnel-domain>`. The OpenSSL extension file `data/tls.ext` covers the bare domain and the wildcard in one line:

```
subjectAltName = DNS:${TUNNEL_DOMAIN},DNS:*.${TUNNEL_DOMAIN}
```